Saga — Project Tracker for AI Agents, a plugin in the Claude marketplace, has both comments and notes. Comments are threaded discussions attached to tasks, meant to leave decision trails, and their tools are `comment_add` and `comment_list`. The notes system holds decisions, context, meeting notes and blockers, and its tools include `note_save` and `note_list`.